Joining a Zoom Video SDK session from Android takes two things: a `sessionName` and a server-generated token. Fields from the Meeting SDK payload have no place in that flow, and the two called out by name are `meetingNumber` and `passWord`. The warning to keep them out of Video SDK flows comes from the Android Video SDK skill in the Zoom plugin, a partner-built Claude plugin in Anthropic's knowledge-work-plugins repository.